**Q: I thought `bypassPermissions` mode meant no prompts, but Claude Code asks me every time it calls one particular claude.ai connector tool, and I even have an allow rule for it. What's overriding my settings?**

Check whether your organization has set that connector tool to `ask`. When it has, and that setting reaches Claude Code in your session, allow rules for the tool don't take effect. Claude Code prompts each time Claude calls it, and that holds even in the `auto` and `bypassPermissions` permission modes.

Where a prompt isn't possible, the call is refused. In `dontAsk` mode, Claude Code denies the call instead of asking. It does the same in a `-p` run that has nothing to answer the prompt.